`tunnel.connectTokenSecret` and `certificates.setupTokenSecret` are Helm values for a Claude Enterprise MCP tunnel that hold names of Kubernetes Secrets, never the tokens themselves. The first names the Secret with the connect token. The second names the Secret with the setup token, which lets the setup component add a certificate authority through the beta tunnel certificate API.

```yaml
tunnel:
  id: tnl_01...
  domain: abc123.tunnel.anthropic.com
  connectTokenSecret: tunnel-connect
certificates:
  setupTokenSecret: tunnel-setup
```

Beside them in `values.yaml`, `tunnel.id` and `tunnel.domain` say which tunnel the install belongs to.